Six months of generated lesson plans and one external PostgreSQL database are what a language-school app wants to keep when it removes self-hosted Claude Managed Agents from its Kubernetes cluster. The team assumed that only recent sessions were at risk and that the database needed no preparation. Both assumptions are wrong.

The uninstall takes the files of every session, however old the session is, so the lesson plans must be copied out beforehand.

The outside database survives, but using it again takes three things that are stored in Secrets that the uninstall deletes:

* The database password
* The encryption key
* Any earlier keys listed in `CMA_STORE__CREDENTIALS_ENCRYPTION_KEYS_RETIRING`

These values are in the `cma-server-db` and `cma-server-keys` Secrets. Those Secrets go by other names when the server values file has `earlierNames: true`, so the team checks for that setting and looks up the earlier names if it is there.